**Q: Honestly, I never know whether to call the custodian or the portfolio platform our book of record. Will Claude tell me which is better when `/pre-meeting` asks?**

The skill tells Claude to recommend neither. In Claude for Financial Advisors, `/pre-meeting` has Claude say what each option gives and leave the choice to you. One point it covers is that a custodian's figures span only the accounts it holds, so a household with accounts elsewhere gets partial totals from it. While the question is open, the read for custodian-only data (accounts, scheduled money movement and alerts) waits for your answer too. It then goes out in the same parallel pull as the read for the figures both systems share.